**Who creates the GitLab webhook for plugin sync?**

Automatic sync of a GitLab-hosted plugin marketplace to a claude.ai organization depends on a webhook in the GitLab project. When the access token in the GitLab configuration (public beta) lacks webhook rights, you add the webhook in GitLab yourself, and automatic sync starts after that. For Claude to create it, the Maintainer role is required, together with **Webhook: Create and Delete** added to a fine-grained token or, on a legacy token, the `api` scope.